**`npx` and the MCP Inspector**

The `npx` command comes with Node.js, and it downloads and starts the MCP Inspector, a testing tool for MCP servers, in one step. You don't install the Inspector beforehand. This command fetches it and connects it to a Python MCP server:

```bash
npx @modelcontextprotocol/inspector python path/to/server.py
```

One requirement applies: the Inspector needs a recent version of Node.js, as listed in the Inspector's documentation.